A coding agent built on Google Cloud spends the start of every session re-reading a large repository to work out what it finished yesterday. Its developer wants it to keep a progress log, but he sees two ways of getting Claude on Google Cloud and is unsure which one allows that.

Both do. The memory tool, which lets Claude store and retrieve files across conversations, is available through the Messages API with all models on Claude Models on Google Cloud (Anthropic managed) and on Claude Models on Google Cloud (Google managed). On either offering, the first session can set up a progress log and a feature checklist under `/memories`. Later sessions open by reading those files and update the log before ending. His application carries out each read and write, because the memory tool operates client-side.